Putting a concept in front of a whole team early, on a shared canvas where everyone can refine it, is how Miro describes the benefit of its integration. Gamma describes a different one: whatever a person designs in Claude can be moved into Gamma and remains fully editable there, through a connection Gamma says it built with Anthropic. Both companies are describing their links to Claude Design.